**Project plan: from a shared key to individual identities**

This plan takes a team from no access to working single sign-on on self-hosted Claude Managed Agents.

**Milestone 0: access.** The product is available on request through your Anthropic account team. If your Claude Console organization has access already, sign in to the Claude Console and switch to that organization to read the product's documentation.

**Milestone 1: baseline.** Out of the box, the server accepts a single shared credential, the server API key. The goal is for each person or service to call the server with a token from your OpenID Connect (OIDC) identity provider. Plan on the key surviving the project, because it continues to work as an administrator credential after single sign-on is on.

**Milestone 2: identity provider work.** Register the server as an API and give it an identifier, for instance `api://cma-server`. Clients then request tokens for that identifier.

**Milestone 3: provider check.** Find out whether the provider signs tokens for all its customers under one issuer URL, as Google and GitHub Actions do. In that case outsiders can get a token for your audience, and the `roles` entries in the sample below are unsafe.

**Milestone 4: settings file.** Add the issuer entry:

```yaml
auth:
  issuers:
    - name: okta
      issuer_url: https://login.example.com/oauth2/default
      audiences: [api://cma-server]
      roles:
        - group: cma-admins
          role: admin
        - group: "eng-*"
          role: developer
```

Compare it with a real token. The `iss` claim must equal `issuer_url`, and the `aud` claim must carry a value from `audiences`, which is where the identifier from milestone 2 goes.

**Milestone 5: restart.** Restart the servers, then confirm that sign-in with a token works.